Suppose an engineer has Claude Code run tests and lint before committing and wants teammates to work the same way. Posting one plain Markdown file with a single line describing it is all the sharing required, and colleagues can take it up right away. That file is a custom skill. For a skill invoked as `/ship`, it sits at this path:

```
.claude/skills/ship/SKILL.md
```

Any other custom skill follows the same pattern, `.claude/skills/<name>/SKILL.md`.